The EasyPost plugin for Claude, found in the Claude marketplace, supports six kinds of request that its listing names. After connecting an EasyPost account, a user can ask Claude to get shipping rates, buy labels, check delivery status, confirm live carriers, add insurance coverage, or check a claim. Two of these, buying a label and adding insurance, charge the payment method on the EasyPost account.